**Q: What is `ANTHROPIC_WORK_SECRET`? Is it another name for the environment key, and who's supposed to populate it?**

They're separate values. In self-hosted Claude Managed Agents (beta), `ANTHROPIC_ENVIRONMENT_KEY` authenticates the worker to its environment's queue. `ANTHROPIC_WORK_SECRET` holds a work item's secret for its session.

Populating it is your job. The poller, `ant beta:worker poll`, sets `ANTHROPIC_SESSION_ID` and `ANTHROPIC_WORK_ID` for an `--on-work` script and passes along `ANTHROPIC_ENVIRONMENT_ID` and `ANTHROPIC_ENVIRONMENT_KEY`. It does not set `ANTHROPIC_WORK_SECRET`. You set that variable yourself by forwarding the work item's secret, so don't write a script that expects the poller to have supplied it.